Update Bundle Repositories is a beta endpoint of the Claude API for Claude Tag. It replaces the GitHub repositories that a Claude Tag Bundle grants Claude write access or read-only access to. The method and path are:

```
POST /v1/organizations/claude_tag/bundles/{bundle_id}/repositories
```

Its single path parameter, `bundle_id`, is a string holding the Bundle's identifier. That identifier starts with `capp_`, as in `capp_011CZkZjLP1cWxj5EtMmdgbq`.